Four values are written into `.env` when the Claude Customer Support Agent quickstart is built for deployment: `ANTHROPIC_API_KEY`, `KNOWLEDGE_BASE_ID`, `BAWS_ACCESS_KEY_ID` and `BAWS_SECRET_ACCESS_KEY`. Each is appended by an `echo` command that comes after the Next.js build:

```yaml
build:
  commands:
    - npm run build # Next.js build runs first
    - echo "ANTHROPIC_API_KEY=$ANTHROPIC_API_KEY" >> .env
    - echo "KNOWLEDGE_BASE_ID=$KNOWLEDGE_BASE_ID" >> .env
    - echo "BAWS_ACCESS_KEY_ID=$BAWS_ACCESS_KEY_ID" >> .env
    - echo "BAWS_SECRET_ACCESS_KEY=$BAWS_SECRET_ACCESS_KEY" >> .env
```

Ahead of these, a preBuild phase executes `npm ci --cache .npm --prefer-offline`. Both phases belong to the project's `version: 1` YAML file for AWS Amplify.